On Monday morning, a hospital's facilities coordinator faces three chores at once. He needs an hour with two colleagues about a boiler inspection, a vendor visit overlaps a staff briefing already on his calendar, and he hasn't reserved any time to write the maintenance report due Friday.

These match the three examples that Reclaim.ai's Claude marketplace listing gives of the complex workflows it supports: finding time to meet with coworkers, resolving conflicts on a calendar, and helping block out time to get work done. The listing says Reclaim.ai works with Microsoft Outlook and Google Calendar and brings this time management directly into Claude. It also says that any calendar changes are drafted for review first, so the coordinator would see the proposed meeting, the resolved overlap and the writing block before applying them.